`extract_form_field_info.py`, a script in the research-agent demo's pdf skill (anthropics/claude-agent-sdk-demos), adds extra properties to its field info JSON depending on field type. A field of type "checkbox" has `checked_value` and `unchecked_value`, the values that check and uncheck it. A "radio_group" has `radio_options`, a list in which each option gives a `value` that selects it and a `rect` bounding its radio button. A "choice" field, meaning multiple choice, has `choice_options`, where each option pairs a `value` with its display `text`.